**Q: I only see errors from the Claude Desktop app itself in our collector. How do I get more detail, or turn these events off entirely?**

Adjust `otlpDesktopLogLevel`, labeled "Desktop telemetry export level" in Claude Desktop on 3P (third-party deployments) and available since version 1.9255.0. It sets the lowest level of the Claude Desktop application's own events to export. The choices are `off`, `error`, `warn`, `info` and `debug`, and the default when unset is `error`, which explains what you see.

This level covers the application's events, separate from tasks and Code sessions. Before choosing `off`, note its side effect: users also cannot rate Claude's responses.